**Q: Can anyone decode `content.#(type=="text").text`? It appears in a `--transform` on an `ant` stream command I inherited for Claude Managed Agents.**

That fragment is part of a GJSON path, the syntax that the `ant` CLI's `--transform` flag uses to extract fields. The full command usually looks like this:

```sh
ant beta:sessions:events stream --session-id "$SID" \
  --transform '{type,text:content.#(type=="text").text,err:error.message}' --format jsonl
```

It shrinks each session event to three fields:

- `type` is the event's type, such as `agent.message` or `session.error`.
- `text` comes from the `content` entry whose type is `text`, which is the piece you asked about.
- `err` comes from `error.message`.

With `--format jsonl`, every reshaped event is printed as a single line of JSON. A shell loop can then read one line per event and pick out `.type`, `.text` or `.err` with `jq`.